**Questions and answers on the Zoom plugin's fallback architecture reference**

*Where is it, and when does it apply?*
"Distributed Meeting Creation and Event Processing with Fallbacks" is a reference in the partner-built Zoom plugin of the GitHub repository anthropics/knowledge-work-plugins, at `skills/general/references/distributed-meeting-fallback-architecture.md`. It advises using its architecture when meetings are created at high volume and event processing has to be resilient.

*What does it consider essential?*
It lists five core considerations: (1) separation of planes, (2) idempotency and dedupe, (3) token isolation, (4) backpressure and queueing, and (5) fallback mechanisms.

*Which fallbacks does the fifth item cover?*
There are three. Retriable failures (`429/5xx/network`) get retries with exponential backoff and jitter. The Zoom API dependency is wrapped in a circuit breaker. A reconciliation poller covers cases in which webhook delivery is delayed or missed.

*How does a webhook endpoint respond to URL validation?*
The `ingestWebhook` example watches for the `endpoint.url_validation` event and returns JSON with two fields. `plainToken` is copied from the payload, and `encryptedToken` is the HMAC-SHA256 of that token, in hex, computed with the webhook secret.

*What meeting state do webhooks produce?*
The `projectEvent` example tracks a status and a participant count through four events:

```ts
if (evt.event === 'meeting.started') current.status = 'in_progress';
if (evt.event === 'meeting.ended') current.status = 'ended';
if (evt.event === 'meeting.participant_joined') current.participants += 1;
if (evt.event === 'meeting.participant_left') current.participants = Math.max(0, current.participants - 1);
```

A start moves the meeting to `in_progress` and an end moves it to `ended`. Joins add one participant and departures remove one, while `Math.max` keeps the count from going negative.